Amara's vaccine research company, on an Enterprise plan, was approved for the Life Sciences Verification Program (LSVP) while its scientists worked in the standalone Claude Science app. With that app closed, she has blocked out an afternoon to apply all over again.

A new application isn't needed, because LSVP access carries over to Claude Science in Claude. On Team and Enterprise, the organization's approval stays in place. Enterprise has one more condition: access still follows the custom roles the program is assigned to. If a scientist at Amara's company seems to lack LSVP access in Claude, the thing to look at is whether that person holds a custom role the program is assigned to. Members who aren't sure which approved use cases they have should ask their admin.